**Skills and file output: is there a separate API?**

*I've already wired up code execution results in Go. Now I'm adding Agent Skills on the Messages API. What else does the request need, and do I write new code to fetch what the skill produces?*

Your existing download code carries over. Agent Skills depend on a code execution tool, so declare one in the same request. With the Anthropic Go SDK, that can be:

```go
Tools: []anthropic.ToolUnionParam{
    {OfCodeExecutionTool20260521: &anthropic.CodeExecutionTool20260521Param{}},
},
```

Files that a skill generates show up like any other code execution output. Check the result block's `b.Content.Type`, take each `FileID` from `b.Content.Content`, and fetch it with `client.Files.Download(ctx, id, anthropic.FileDownloadParams{})`. The skills themselves go in the request's `Container` field, through its `OfContainers` variant.